**Mapping app roles to gateway policy**

Suppose an organization wants its gateway's policy to follow app roles, with Claude Desktop on 3P users signing in against the app registration of the organization's own API. Routing the Microsoft Foundry provider through the gateway with `inferenceFoundryBaseUrl` delivers tokens for the Azure Cognitive Services audience instead. For sign-in against your own API's registration, configure the gateway provider and its Entra ID sign-in rather than the Microsoft Foundry provider.